A build engineer wants to know which of his agent's tools are slow. His workaround saves a timestamp before each call and subtracts it afterwards, with a dictionary to match starts to ends.

The Python Agent SDK (`claude-agent-sdk`) can report the timing directly through hooks, the callbacks that run on agent events. Both `PostToolUseHookInput`, received after a tool call succeeds, and `PostToolUseFailureHookInput`, received when a tool execution fails, have a `duration_ms` field. It is an `int` giving the tool execution time in milliseconds. The same helper serves both events:

```python
def record_timing(hook_input):
    ms = hook_input.get("duration_ms")
    if ms is not None:
        print(hook_input["tool_name"], ms)
```

The field is optional in both types, so the helper skips inputs that lack it. `PreToolUseHookInput`, which arrives before the tool runs, has no such field.